**Declaring `httpx2` alongside `anthropic` 1.x**

`httpx2`, the maintained fork of `httpx`, is installed transitively with version 1.x of the `anthropic` Python SDK for the Claude API. A project that never imports it has nothing to declare. Once any project module imports `httpx2` directly, it should be added to the declared dependencies:

```
anthropic>=1,<2
httpx2>=2.0
```

The older `httpx` package stays in the list only if the project still uses it for something other than the SDK.